**`mcpWriteToolsAlwaysAllowEnabled` and `mcpPersistentAlwaysAllowEnabled`**

`mcpWriteToolsAlwaysAllowEnabled` and `mcpPersistentAlwaysAllowEnabled` are Claude Desktop administrator keys. Setting either one to `false` limits a user's approval of a local Microsoft 365 connector write tool to one task or Code session, and Claude Desktop then doesn't use an **Always allow** that a user already gave in a Code session. Set the key before devices update, since version 20.12914.0 or later offers approvals for more than one call. Neither key adds a prompt in Auto mode or bypass permissions mode.